Plugin auto-update in Claude Code changed across two releases dated April 23, 2026. In 2.1.119, a plugin pinned by another plugin's version constraint began auto-updating to the highest git tag that satisfied the constraint. Version 2.1.118 had made skips visible: when auto-update passed over a plugin because of another plugin's version constraint, the skip appeared in `/doctor` and in the `/plugin` Errors tab.